**Q: Our prototype uses Claude Mythos Preview with on-demand compaction on the Claude API. Production will be Microsoft Foundry or maybe Google Cloud. Can we keep the same model?**

Plan on changing it. The Claude API lists Claude Mythos Preview for on-demand compaction, but none of these offerings do: Microsoft Foundry (hosted on Anthropic), Microsoft Foundry (hosted on Azure), Claude Models on Google Cloud (Anthropic managed) and Claude Models on Google Cloud (Google managed).

To stay in the Mythos family, Claude Mythos 5.2, Claude Mythos 5.1 and Claude Mythos 5 are listed on both Google Cloud offerings and on Microsoft Foundry (hosted on Anthropic). The Azure-hosted offering lists no Mythos model. On-demand compaction, where your application triggers Claude's conversation summary, is in beta and needs the `compact-2026-09-04` header.